From 6,745 MB down to 609 MB: that was the fall in memory use on one benchmark of 2,000 repeated builds, as Anthropic reported in July 2026. Alongside the number, Anthropic stated that all memory leaks detectable by the team's tooling had been fixed. Both results concern Bun after Jarred Sumner ported it from Zig to Rust using Claude Code.